Hookify patterns are written in Python regex syntax. `\s` is whitespace, `\.` a literal dot, `|` OR, `+` one or more, `*` zero or more, `\d` a digit and `[abc]` a character class. The hookify plugin's help gives these examples:

- `rm\s+-rf` matches "rm -rf"
- `console\.log\(` matches "console.log("
- `(eval|exec)\(` matches "eval(" or "exec("
- `\.env$` matches files ending in .env